**Q: I finished a migration checklist for Claude Opus 5.6. Can I copy it as is for Claude Sonnet 5.6?**

Almost. The changes that Claude Opus 5.6 introduced on the Claude API apply to Claude Sonnet 5.6 too, with a single exception: data retention. Claude Opus 5.6 requires 30-day data retention unless Anthropic has authorized the organization to use it with zero data retention. Claude Sonnet 5.6 has no retention requirement, so delete that line from the copy.

Keep the shared items, such as the `schema_enforcement_failed` stop, the history-editing check enforced for every account, and the missing `computer_20251124` tool. Then add Sonnet's own two changes from Claude Sonnet 5.5: `between_tools` returns a 400, and default effort falls from `high` to `medium`.